**I'm giving each research agent its own set of allowed sites, and the coordinator a separate set with no overlap. Anything to watch for before I ship this on Claude Managed Agents?**

Yes, that layout will fail. In a multiagent session (beta), a roster agent's `allowed_domains` is intersected with the coordinator's allow-list. With no overlap, nothing is left. The failure is easy to miss because the `web_search` or `web_fetch` tool stays present on the subagent, but every call fails with `url_not_allowed`.

Keep each roster agent's allow-list inside the coordinator's. If one researcher needs `papers.example` and another needs `filings.example`, put both domains on the coordinator's list, then let each researcher list its own subset.